In an online forum, a stranger posts a link promising that it will let Claude tidy up anyone's shared drive. Gareth, who runs a neighborhood bakery, figures that anything Claude accepts must have been checked by Anthropic.

That assumption is mistaken. The link is a remote MCP (Model Context Protocol) server, and he would add it as a custom connector. Custom connectors let Claude connect to arbitrary services that Anthropic has not verified. Connecting Claude to an external service grants it the ability to access and potentially modify data in that service, based on the user's own permissions. Gareth should connect only to remote MCP servers he trusts, and he knows nothing about who runs this one. For the connectors he does add, he should stay aware of Claude's interactions with them.